A web developer lost an afternoon to silent Zoom callbacks on Windows and asks why the SDK documentation never warned her that her app had to process system messages. The Zoom plugin's Windows message loop guide gives four reasons. Windows developers are expected to know about message pumps, the loops that fetch and dispatch queued messages. The sample code does use one, but in different patterns that might not be obvious. The requirement is not stated explicitly because the SDK works fine when an app already has a message loop. And the issue is platform-specific, affecting only the Windows SDK.

Her fix is to read messages with `PeekMessage()` or `GetMessage()` and pass each to `TranslateMessage` and `DispatchMessage` whenever she waits on a callback.